A newsroom's fact-checking dashboard shows a coloured light for every agent job. At present the light is either green or red, and editors restart jobs by hand whenever it leaves green.

Claude Managed Agents gives the dashboard finer signals. `session.status_running` means that the session has started running and the agent is actively doing work. `session.status_rescheduled` means that a retryable error occurred and the session is (re)scheduling, ready to be picked up by the orchestration system. `session.error` reports an error that occurred during processing.

A clearer mapping shows green for `session.status_running`, shows amber with a label such as "retrying" for `session.status_rescheduled`, and writes each `session.error` to the job's log. The event that marks a session as ended and irreversibly unusable is a separate one, `session.status_terminated`. All of them arrive on `GET /v1/sessions/{id}/events/stream`.